A communications manager finds a striking statistic in an AI-drafted press note and cannot tell where it came from. Kate Hostetler, Senior Product Marketing Manager at Miro, described a rule for this in Anthropic's Q&A on Claude Cowork. Anything that makes a factual claim has to trace back to a real source. For her team, Claude is required to add a link to where each claim came from, "whether that's a Slack message, a doc, or a webpage." Under a rule like that, the manager could follow the link and confirm the number. Hostetler explained the reason: "Making everything checkable matters more the more people are building." The links do not replace sign-off. She said a human still owns the final call on anything external, which would include a note going out to the press.